When a Claude Enterprise organization has finished with one of its management keys, the deletion happens in claude.ai and not in the Claude Console. After signing in, choose **Organization settings** and then **API**. That path leads to the API settings page, which you can also reach directly at https://claude.ai/admin-settings/api-access. The key being removed is an Enterprise Admin API key. Keys of this kind never expire, so an unused one remains until someone deletes it.